# Code review: IP allowlist sync job (Python SDK)

This job copies a local list of ranges to the organization's IP allowlist through the Claude Admin API (beta `admin-ip-allowlist-2026-10-22`).

```python
import anthropic

client = anthropic.Anthropic()
wanted = ["203.0.113.5/24", "203.0.113.0/24", "2001:DB8:0:0::/48"]

current = client.beta.organization.ip_allowlist.retrieve()
if sorted(wanted) != sorted(current.ip_ranges):
    client.beta.organization.ip_allowlist.update(
        ip_ranges=wanted,
        ip_ranges_version=current.ip_ranges_version,
    )
```

**1. The comparison ignores normalization.** The API stores `203.0.113.5/24` as `203.0.113.0/24`, a bare `203.0.113.5` as `203.0.113.5/32`, and `2001:DB8:0:0::/48` as `2001:db8::/48`. Normalize before comparing. Note also that `ip_ranges_version` depends on the ranges alone: identical lists share a version whether the allowlist is on or off.

**2. Two entries are one network.** The first two items get 400 `ip_allowlist_duplicate_range`. Keep a single entry for the network returned in `ip_range`.

**3. Other 400s need distinct messages.** `ip_allowlist_range_too_broad` returns the range to split in `ip_range`. `ip_allowlist_too_many_ranges` calls for removing or combining ranges, and `ip_allowlist_too_many_changes` calls for several requests. `organization_type_not_supported` means the endpoints don't serve this organization type, for example one no longer on Claude Enterprise.

**4. The two 409s differ.** For `ip_allowlist_version_mismatch`, read the list again, reapply the change and send the result. For `ip_allowlist_busy`, another change to the organization was under way, so pause a few seconds and resend.

**5. Uncertain failures need a read.** A refused request saves nothing. After a timeout, an automatic retry or a 503 (the list couldn't be read or saved, or the save couldn't be confirmed), an earlier attempt might have been saved. Wait a few seconds and read before trying again. Repeating a saved write changes nothing if nothing else changed the list.